`python -c` with a double import gives a fast look at an environment after an upgrade to the `anthropic` Python SDK 1.x. It imports `anthropic` together with `httpx2`, the maintained fork of `httpx` that 1.x uses as its HTTP layer, and then prints the installed SDK version. The check applies only once 1.x is installed in that environment.

```bash
python -c "import anthropic, httpx2; print(anthropic.__version__)"
```